A missing leg in a Pythagorean theorem problem, a decimal product smaller than both of its factors, and a relationship that is linear but not proportional are all identified as cases students most often get wrong. The same holds for a midpoint or just-below-boundary number in rounding and for start-unknown story problems in grades K–2. Each marks the hard end of the span of cases Claude must enumerate before writing practice problems. They are the examples of the structurally hardest case in `references/math.md`, loaded by the `k12-lesson-plan-creation` skill in Claude for Teachers.